Code that hands Claude a PDF by reference, using the `file_id` of a Files API upload, has to change before it runs on certain platforms. There the file must be encoded as base64 and carried in the request. PDF support still covers all models on these platforms, and only the form of the source is limited. The platforms with this base64-only rule are Claude Models on Google Cloud (Google managed), Amazon Bedrock, and Amazon Bedrock (bedrock-runtime).